A plugin id in Claude Code has the form `plugin@marketplace`. Each of its two parts may contain only the letters a-z and A-Z, digits, `.`, `_` and `-`, and must start with a letter or digit. `claude plugin validate` enforces this with two errors. `Claude Code cannot install plugin "<name>".` calls for changing the entry's `name`, and `Claude Code cannot install plugins from marketplace "<name>".` calls for changing the marketplace's `name`.